**`memory_store_id` path parameter (Retrieve a Memory Store, Amazon Bedrock)**

`memory_store_id` is the only path parameter of the beta Retrieve a Memory Store endpoint for Managed Agents on Amazon Bedrock. It is a string holding the ID of the memory store, a named container for agent memories, that the caller wants back. Such IDs begin with the prefix `memstore_`; one example is `memstore_01Wf3kQ8tZxB2mVr7HcJ4aNd`.

```
GET /anthropic/v1/memory_stores/memstore_01Wf3kQ8tZxB2mVr7HcJ4aNd
```